`client.messages.create(...)` in the Anthropic Python SDK is wrapped, in a complete error handler, by seven `except` clauses. They run from `BadRequestError` through `AuthenticationError`, `PermissionDeniedError`, `NotFoundError` and `RateLimitError`, then `APIStatusError`, and end with `APIConnectionError`. All seven classes are reached through the `anthropic` package.

```python
import anthropic

try:
    response = client.messages.create(...)
except anthropic.BadRequestError as e:
    print(e.message)
except anthropic.AuthenticationError:
    print("Invalid API key")
except anthropic.PermissionDeniedError:
    print("Key lacks permissions")
except anthropic.NotFoundError:
    print("Invalid model or endpoint")
except anthropic.RateLimitError:
    print("Rate limited")
except anthropic.APIStatusError as e:
    print(e.status_code, e.message)
except anthropic.APIConnectionError:
    print("Network error")
```